**Pre-flight checklist: enabling HIPAA readiness on Claude Models on Google Cloud (Anthropic managed)**

This checklist is for administrators of Claude Models on Google Cloud (Anthropic managed), the Claude API run by Anthropic and reached through a Google Cloud project, who intend to enable HIPAA readiness in the Claude Console.

**Confirm the three requirements**

- The organization has active negotiated pricing with Anthropic. Allow a day or more after the pricing takes effect for the **HIPAA compliance** card to show up.
- The organization has no zero data retention (ZDR) arrangement.
- You open the Claude Console with the `roles/claude.admin` role.

When a requirement is unmet, or the card is still missing, contact your Anthropic account representative or the Anthropic sales team.

**Understand the commitment**

- The configuration is permanent, and no administrator can switch it off later.
- Its scope is the whole organization.
- HIPAA readiness on another Anthropic organization doesn't transfer to this one.
- Read the feature eligibility table and "What HIPAA readiness does not cover" before proceeding. The HIPAA Implementation Guide at `https://trust.anthropic.com/resources` lists requirements and covered features.

**Plan for the acceptance record**

Accepting Anthropic's Business Associate Agreement (BAA) follows the steps in "Enable in the Console (standard BAA)". Anthropic then sends a record of the acceptance to the email address given at account setup.

- To copy a second person, enter one additional address before you accept. It must share the setup address's domain, and the option is unavailable when the setup address is at a public email provider.
- Check whether any workspace has a customer-managed encryption key. If one does, the email might not be sent, so download the BAA from the card after accepting.